Three services at a ticketing company, one each in Python, TypeScript and Go, contain their own copy of the same branch: run the agent's requested action, wait for approval, or skip it. The copies have drifted apart.

For custom tools in Claude Managed Agents (beta), which the application executes itself, the SDKs' tool runners can handle this logic. They act on each call's `evaluated_permission` value (`allow`, `ask` or `deny`) in Python SDK 2.16.0, TypeScript SDK 1.16.0, Go SDK 2.17.0 and later versions. Environment workers in those versions handle it too.

Two cautions apply. Older tool runners and environment workers can run denied calls, so update to the latest SDK version before setting a policy on a custom tool. Also, the application still sends the confirmation for an `ask` call itself, as a `user.tool_confirmation` event with `result` set to `"allow"` or `"deny"`.